`WaitTool20261101` is the tool in the Claude Messages API that the model calls when it has nothing to do until a running tool call has a result. Anthropic's API reference says to declare it from the first request of a conversation, so that `tools` does not change midway. Declaring it becomes mandatory for a request once `messages` holds a `tool_result` whose `status` is `running`, or a later result for the same call.